Adding a contact to an address book in Zoom Contact Center takes a POST to `/contact_center/address_books/{addressBookId}/contacts`, whose operation ID is `createContact`. A GET on that path returns the book's contacts and is called `listContacts`. Working with one contact needs two IDs, since GET, PATCH and DELETE go to `/contact_center/address_books/{addressBookId}/contacts/{contactId}` to read, update or delete it. These endpoints are recorded in `contact-center.md`, the reference file in the Zoom plugin for Claude.